**Prefill, sampling parameters, forced tool use: three 400 suspects**

Prefill (writing the start of Claude's reply in the request), sampling parameters (settings that shape how output is sampled), and forced tool use (requiring a tool call) have one thing in common on Claude Opus 5.6. Each is a setting that can make a request to `claude-opus-5-6` return a 400 error. The three are examples and may not be the whole list, so a request that uses none of them can still be rejected over some other setting.